**A 404 or 503 when reading an eligibility list**

HTTP status 404 from `GET /v1/user_profiles/eligibility_lists/{eligibility_list_id}` on the Claude API can carry the code `eligibility_list_not_found`, while status 503 can carry `authorization_check_unavailable`. A client finds either code in the response body at `error.details.error_code`. These two are not the only possible failures, since the general HTTP errors apply as well. Both codes belong to Get Eligibility List, a beta endpoint restricted to platforms that Anthropic has approved for it.